**I thought Claude's Mobile app restriction always starts off. Does enabling HIPAA change that?**

It depends on the date. The default is No restriction, with one exception: organizations that enable HIPAA for the first time starting December 2, 2026 begin with Block all mobile apps. That option also covers mobile browsers that can be detected.

Organizations that enabled HIPAA before December 2, 2026 start with No restriction, and applying the HIPAA configuration later doesn't change the setting.

The starting value isn't locked. Owners, Primary Owners, and users in custom roles with Owner access can change it. Doing so doesn't change which features your BAA (business associate agreement) covers.